To state the exclusion of warranty most effectively, a developer releasing a program under GPLv3 is advised that the safest place for the license notices is the start of each source file. At minimum, a file should carry the "copyright" line plus a pointer to the full notice, and the author should supply electronic and paper mail contact information as well. This guidance comes from the GPLv3 appendix "How to Apply These Terms to Your New Programs", reproduced in the third-party notices of Anthropic's anthropics/skills repository.